**Q: Our company has two Linear workspaces. I believe one deployment of the Claude Linear quickstart can serve both if I configure an allowlist. True? And where would I find the IDs?**

True. By default, the Linear × Claude Managed Agents bridge in anthropics/claude-quickstarts belongs to the first Linear workspace that installs it, and installs from other workspaces are refused and revoked. Setting `LINEAR_ALLOWED_ORG_IDS` in `.env` lets you serve more than one workspace. The same variable is how you pin which workspace owns the bridge when you only want one. For the values, check the server output, because the server logs the organization ID on install. Every mention from an installed workspace runs a session on your Anthropic credentials.